Migrating Messages API code from Claude Sonnet 5.6 to Claude Opus 5.6 preserves the settings for thinking and tool choice, and the default effort is `medium` on both models. Two tasks are called out for this move: check the data retention requirement of Claude Opus 5.6, and replace any Sonnet model that the code names as an advisor (for the advisor tool, in beta) or as a fallback.